A ski resort's web coordinator has Claude read the resort's snow report page each morning to draft a social post. The page is updated often, and she worries that a stored copy from earlier could be returned in place of the current text.

The Claude beta Messages API lists several versions of the web fetch tool, among them `BetaWebFetchTool20250910`, `BetaWebFetchTool20260209` and `BetaWebFetchTool20260309`. The one described for her problem is `BetaWebFetchTool20260309`, the web fetch tool with a `use_cache` parameter for bypassing cached content.

Each version is a separate variant of `BetaToolUnion`, the set of tool definitions that the API lists. Her first step is to see which web fetch version her integration declares. With `BetaWebFetchTool20260309` declared, `use_cache` is the parameter that lets her bypass the cached copy of the snow report.